A guarded setup script is the alternative to `ant apply`, the CLI command that syncs file-defined agents, for creating a Claude Managed Agents (beta) agent. The script calls `agents.create()` only when no agent ID exists yet, then persists the returned ID. A config file, an environment variable or a secrets manager can hold it. From then on, every run loads the saved ID and calls `sessions.create()`.